**`output_format=Invoice` or `output_format=Invoice(...)`?**

*I figured I should build an `Invoice` object, maybe with the raw invoice text stuffed inside, and hand that to the parse call. Right?*

No. In the Anthropic Python SDK, the `output_format` parameter of `client.messages.parse()` takes the Pydantic class itself. The class acts as the schema for Claude's structured outputs, describing the fields the response must follow. The raw text travels separately, in an ordinary user message:

```python
import anthropic
from pydantic import BaseModel


class Invoice(BaseModel):
    customer_name: str
    date: str


client = anthropic.Anthropic()
invoice_text = "Date: 2024-01-15\nCustomer: Acme Corp"

response = client.messages.parse(
    model="claude-opus-5-6",
    max_tokens=4096,
    output_format=Invoice,
    messages=[
        {"role": "user", "content": f"Extract invoice data from: {invoice_text}"}
    ],
)
```

Write `Invoice` with no parentheses. The extracted result is then available as `response.parsed_output`.